**Which privacy-legal command answers "does this need a PIA"?**

When someone asks "is this okay from a privacy perspective", "privacy check on X", "triage this feature" or "does this need a PIA" (privacy impact assessment), or simply describes a new vendor relationship, product feature or processing activity, the matching tool in Anthropic's claude-for-legal Privacy Counsel plugin is the use-case-triage skill. Its argument hint is `[describe the data processing activity or feature]`, so the user writes that description after the slash command:

```
/privacy-legal:use-case-triage "New feature that uses behavioral data to personalize content recommendations"
```